After moving to `@anthropic-ai/sdk` 1.0.0, a developer of a museum audio-guide chatbot finds that a TypeScript statistics job no longer type-checks. The job tallies the kinds of blocks in each beta message, and it assumed that anything other than a string was an array.

That SDK version uses Claude API version `2026-10-21`, and in it `BetaMessageParam` is a union with one type per role. Content is optional on the system type, so a message's `content` can be `undefined`. Test for an array directly:

```typescript
// Before
const types =
  typeof message.content === "string" ? [] : message.content.map((block) => block.type);

// After
const types = Array.isArray(message.content) ? message.content.map((block) => block.type) : [];
```

The indexed type `BetaMessageParam["content"]` also includes `undefined`. Where the job's helpers accept only visitor questions and Claude's replies (user and assistant content), annotate them with `BetaMessageContentParam`.